A customer who buys API access from a platform can't have their user profile created in the Claude Console when being onboarded to Enterprise Frontier Safeguards (EFS). The platform creates the profile through the API for this kind of customer, because the Console offers no way to set one field. That field is `access_type`, which C# and Go call `AccessType` and which Java and PHP call `accessType`.